**Is a plain Java class enough for Claude's tool input?**

*I have `MyInput`, an ordinary class with bare fields. Can I turn the arguments Claude sends for a tool call into one of those?*

On the non-beta path of the Anthropic Java SDK, change the class first. For `.convert(MyInput.class)`, `MyInput` must be a record or have `@JsonProperty` on its fields.

The call depends on the block class. Non-beta `ToolUseBlock` and `ServerToolUseBlock` have no `.input()` method, so you go through `._input()`:

```java
block._input().convert(MyInput.class)
block._input().convert(Map.class)
```

Here `block` is one of those two types, and the second line yields a `Map` with no class of your own. The beta `BetaToolUseBlock` differs, since it offers `.input(MyInput.class)` directly.